Someone who needs figures from Databricks tables but does not want to write complex SQL can put the question to Claude in plain English, for example "What was our revenue growth last quarter?" Through the Databricks integration, the question is translated into a SQL query and executed. The Databricks component that Claude uses for this translation is Genie, a natural language interface that draws on table and column metadata to interpret business terms.